A trip through the traces of a due-diligence research agent shows something odd. The top-level Claude call has a second model ready for declined requests, yet a `summarize_document` tool sometimes hands back an empty string, and a helper agent sometimes reports nothing.

Both make Claude API calls of their own. A model call inside a tool and a subagent's call are separate request paths, and each needs its own fallback, which is the step that sends a refused request to another model. Coverage on the main call doesn't extend to them. A classifier refusal returns HTTP 200, so error handlers around the tool don't catch it.

The fix is to list every place in the agent that calls Claude. Each one should check for `stop_reason` equal to `refusal`, discard partial output, and retry on another model through server-side fallback (beta), client-side fallback (beta) or custom code.